A mixed-turn handler for the Claude API collects `tool_result` blocks for client `tool_use` calls and sends them back when `stop_reason` is `tool_use`. The same handler is correct when Claude uses only one kind of tool. Client-only turns follow that identical continuation path. Server-only turns, where Anthropic runs every call, need no `tool_result` blocks because the results are normally in the response already. A server-only turn that returns suspended, for example with `pause_turn`, is re-sent as-is, or continued with its resumption token under Resumable Messages (beta).